**"Waiting for API response · will retry in …" in Claude Code**

After 20 seconds of silence, Claude Code shows "Waiting for API response · will retry in …". That wording and delay date from release 2.1.185 on June 20, 2026; earlier the text was "No response from API · Retrying in …" and came after 10 seconds. The message is the stream-stall hint. Three days before, on June 17, 2026, release 2.1.181 had replaced the "Connection closed while thinking" message with an automatic retry for API connections lost mid-thinking, an improvement to auto-retry.